A cleanup script that removes all old workspace disks looks tempting to the maintainer of a genealogy research agent, who sees more volumes than expected. The agent runs on self-hosted Claude Managed Agents on GKE, and its sandbox chart was just reinstalled after GKE removed Agent Sandbox `v1alpha1`.

A blanket delete would destroy session data, because deleting a volume permanently deletes its files. The next task after reinstalling is updating owner references from `agents.x-k8s.io/v1alpha1` to `agents.x-k8s.io/v1beta1`, so that deleted sandboxes stop leaving volumes and Secrets behind. Any sandbox deleted before that update left its volume in place. To find those, compare two lists:

```bash
kubectl -n cma get pvc
kubectl -n cma get sandboxes
```

A volume named `workspace-<sandbox-name>` is the one to delete only when its sandbox is missing from the second list. All other volumes stay.